Every step or phase in the body of an Anthropic Cookbook follows the same shape: a clear header, text describing what is about to happen, the code, text describing what was learned, and the expected output when that is relevant. A step may also carry an optional callout covering why it works, when to use it, or its limitations. The cookbook-audit skill in anthropics/claude-cookbooks lists these elements as its Main Content requirement.